**Which changes take effect without redeploying on Modal**

Secrets are read at the moment a container starts, so updating only the Modal secret requires no new deployment. Code is different: a change to `sandbox_runner.py` or `modal_sandbox_webhook.py` must be followed by a redeploy. A developer who is iterating and wants to begin from a clean slate can run `modal app stop self-hosted-sandboxes` ahead of that redeploy. These rules apply to the Modal demo for managed-agent sessions in Anthropic's `anthropics/claude-quickstarts` repository.